# Five mistaken beliefs about async tools

Async tools on the Claude Messages API let an application answer a slow custom tool call at once, using a `tool_result` block whose `status` is `"running"`, and send further results for that call afterward. Those further results are called late results. The feature needs no beta header of its own.

**"Two `user` messages in a row keep two results apart."** They don't. The API merges consecutive `user` messages, so both results land in the same place. Only a response from Claude separates one result of a call from the next.

**"Output that trickles in after the final result can still be forwarded."** The final result closes the call. Anything the job produces later is discarded.

**"Once the call is over, its tool can leave `tools`."** The definition belongs in every later request of that conversation, whether or not the call has ended. A request without it returns a 400 error. An application that wants Claude to stop calling a custom tool leaves the definition in place and withdraws the tool with a `tool_removal` block, one of the mid-conversation tool changes, which are in beta and which some models lack.

**"A late result can hold anything an ordinary result can."** This is nearly true. The `content` rules match those of any `tool_result` block, with one exception: `tool_reference` blocks are barred from both running results and late results. A call that returns them waits until the tool has finished and sends them in a single final result, as its first result.

**"A late result that repeats my job ID is trustworthy."** The ID can help Claude match output to a call when several are running. The block is still tool output and gets handled as untrusted.